**The `Agent` class in the claude-quickstarts `agents` project**

`Agent` is the class used to create an agent in the `agents` project of anthropics/claude-quickstarts. It is imported from `agents.agent` and constructed with `name`, `system`, `tools` and `mcp_servers`. Calling `run` with the user's prompt as a string returns the response.

```python
from agents.agent import Agent
from agents.tools.think import ThinkTool

agent = Agent(
    name="MyAgent",
    system="You are a helpful assistant.",
    tools=[ThinkTool()],
    mcp_servers=[
        {
            "type": "stdio",
            "command": "python",
            "args": ["-m", "mcp_server"],
        },
    ]
)

response = agent.run("What should I consider when buying a new laptop?")
```